Ingrid, a platform engineer, already gathers telemetry from company systems in her own collector and wants Claude activity to land there too. She knows of Anthropic's Compliance API and Analytics API but isn't sure what applies, because her company runs Claude Desktop on third-party (3P), the mode that routes inference through the organization's own provider.

OpenTelemetry export is the fit. Sending it to your own collector achieves many capabilities of the Compliance API and Analytics API on 3P, though "many" should not be read as all.

A second route depends on how the organization is managed. If it is managed from the Enterprise Admin Console, it can turn on the Compliance API and read administrator activity from that API's Activity Feed.